Stuck at an airport, a film-festival programmer wants to tell Claude from her phone to work on the machine back at her desk. The festival's developer goes to enable that and finds that he cannot.

The setting is Computer access, and Claude Enterprise keeps it off for organizations with customer-managed encryption keys (CMEK). It is what lets Claude use a member's computer in chats on the web or in the mobile apps, and in cloud runs of scheduled tasks. Chats in Claude Desktop on that same computer are not governed by it.

For work done in a browser, such as the festival's submissions site, Claude in Chrome lets Claude use a member's browser and is encrypted with the festival's key. Its setting is reached from the **Claude in Chrome** item under **Organization settings** in claude.ai, at claude.ai/admin-settings/browser-extension.